Message thread lifetime should be planned at 5 minutes. The count starts from the last response that the API stored for the thread, which is the short-lived server copy of a conversation offered in beta by the Claude Messages API. Treat the figure as an expectation and not a guarantee: threads are best-effort, and one might end before the 5 minutes have passed. A continue request on a thread that has ended returns a 404 error with the code `thread_not_found`.